Slack's push to get product managers (PMs) using Claude "was the most self-organized thing you could possibly imagine," according to Chief Product Officer Jaime DeLanghe. One PM got the developer experience lead to help him get set up, then wrote a canvas showing what he did and how. Other PMs copied the format, and teams organized workshops and built their own git repos. Anthropic's article concludes that a short "what I did and how" doc turns one person's setup into a team template or skill.